**The `mcp_oauth` vault credential in Claude Managed Agents**

An `mcp_oauth` vault credential in Claude Managed Agents is keyed by `mcp_server_url`. When a session's agent declares an `mcp_servers` entry with exactly that URL, Anthropic attaches the token to the connection outside the sandbox. The container therefore holds no token that a prompt injection could read. The match is strict: the agent's `mcp_servers[].url` and the credential's `auth.mcp_server_url` must agree character for character. In Anthropic's Sentry triage quickstart, both values are `https://mcp.sentry.dev/mcp`.